The `fromEnv()` builder method in the Anthropic Java SDK v3 (Claude API version `2026-10-21`) yields to a credential set in code. When `apiKey`, `authToken` or `configurationProvider` is set, it takes no credential from the environment or from a profile on disk, whether it is called before or after the setter. In v2, a key or token that it found could be sent as well, or instead.

```java
AnthropicClient client = AnthropicOkHttpClient.builder()
    .fromEnv()
    .authToken(authToken)
    .build();
```